A Go program that uses Claude Managed Agents, which has beta support in Anthropic's Go SDK, needs two naming facts. Its event types can be found by looking for the prefix `BetaManagedAgents`. The agents API hangs off the client under capitalized names, unlike the lowercase `client.beta.agents` of the Python SDK, and is written as follows:

```go
client.Beta.Agents
```